**Feeding command output to Claude without opening a chat**

Every Friday, Yusuf writes a short status update for his team. His routine is to print the recent commits, copy them, open Claude Code, paste them in, and ask for a summary. He would like a single line that a script can run.

Claude Code can run non-interactively with `claude -p`, and it accepts input piped from another command. Yusuf's whole routine becomes:

```bash
git log --oneline -20 | claude -p "summarize these recent commits"
```

Here `git log --oneline -20` lists the last 20 commits, the pipe hands that text to Claude Code, and the quoted string after `-p` is the prompt. Non-interactive mode is intended for CI, pre-commit hooks, and batch processing, so the same pattern works in places where nobody is sitting at the keyboard.